A backend developer hears that idle coding sessions will soon be cleaned off company laptops, and he asks what happens to his half-finished branch and his repository folder.

With `codeSessionRetentionDays` set, automatic deletion in Claude Desktop on third-party (3P) removes an idle Code session and its conversation. It also removes the session's Git worktree, except in some cases, such as when the worktree has uncommitted changes or the session is pinned. Pinning doesn't exempt the session itself. Other files in a working folder that he chose stay.

Version 20.3155.0 or later adds two behaviors. The app deletes addresses visited in the built-in browser that are older than the period. It also keeps an idle session, even past the period, while a session forked or started from it is in use or hasn't itself been idle for the period.